**An approved channel that still fails to register**

Being on the organization's `allowedChannelPlugins` list does not guarantee that a Claude Code channel registers. That managed setting names the plugins an admin permits to act as channels, the research preview MCP servers that push events into a session. If a listed channel isn't registering, look at which version of the MCP protocol its server negotiates. Registration fails, even for a listed plugin, when the negotiated version is revision 2026-07-28.